Claude Code reads its configuration from files such as `CLAUDE.md`, settings files, and definitions for hooks, MCP servers and skills. When Claude ignores an instruction or a configured feature never appears, one of three causes is usually responsible: the file didn't load, it loaded from a different location than you expected, or another file overrode it. Inspecting what Claude Code actually loaded, with commands such as `/context`, `/doctor`, `/hooks` and `/mcp`, narrows down which of the three applies.